"Not executed: the preceding write_file call failed." is the sort of short message a Claude API application sends for a tool call it deliberately did not run. The situation arises when calls from one Claude turn are run in sequence and an earlier one fails. Omitting the answer is not allowed, because every `tool_use` block needs a reply. The message goes in the `content` of a `tool_result` block that references the skipped call through `tool_use_id` and is flagged with `"is_error": true`.